# Decision guide: identity and per-user types in beta organization Analytics

The Claude API's beta organization Analytics API has types for who generated usage and other types for what one person did in a product. The question being asked decides which type to look at.

**If the question is what kind of identity a row's usage is attributed to,** look at `BetaAnalyticsActorType`. Its value is `"user_actor"`, `"service_account_actor"`, `"federated_actor"` or `"api_actor"`.

**If code has to handle the actor value,** look at `BetaAnalyticsActor`. An actor can be any one of four types, so handling all of them means covering this list:

- `BetaAnalyticsReportUserActor`
- `BetaAnalyticsServiceAccountActor`
- `BetaAnalyticsFederatedActor`
- `BetaAnalyticsAPIActor`

**If the question is about one user's day in Claude.ai,** the type is `BetaAnalyticsChatMetrics`, which holds Claude.ai activity metrics for a single user on a given day.

**If it is about the same user's day in Claude Code,** the type is `BetaAnalyticsClaudeCodeMetrics`.

**If it is about Claude Tag,** the type is `BetaAnalyticsClaudeTagMetrics`. Its description is worded more narrowly than the other two: it covers a single *linked* user on a given day.

**If code has to recognize Claude Tag categories,** use `BetaAnalyticsClaudeTagCategory`. Five values exist, and a complete handler covers `"scheduled"`, `"proactive"`, `"monitoring"`, `"engaged"` and `"dm"`.